**Q: How do I fix files that are blocking my standalone Claude Design project from moving to Claude?**

Download the project first so you keep a copy of anything you remove. Fixing happens in the standalone version and requires a paid plan. Match each file's listed reason to its fix:

- Too large for an artifact: shrink or remove it. The list shows each file's size and the limit.
- With a name an artifact can't use: rename it.
- A kind an artifact can't hold: convert or remove it.
- Can't be opened: save it again, or remove it.
- With characters that can't be read: fix or remove it.
- Can't go in an artifact: remove it.

When the files are fixed, start the move review again.